If a tool in an MCP App's view returns 150,000 characters of text, Claude sees the opening 100,000 and a line noting that the remainder was removed. Oversized `structuredContent` can fare worse, since the whole value may fail to reach Claude instead of arriving shortened. Keeping output within 100,000 characters avoids both outcomes. That number is the result text limit on app tools, which let Claude act on what an MCP App shows.